Which request is this, and what became of it? Every Message Batch result from the Claude API answers both questions. A request created with the identifier `"request-1"` shows that string again in `result.custom_id`. Its fate, whether `"succeeded"`, `"errored"`, `"canceled"` or `"expired"`, is the `type` of the nested `result.result` object. This TypeScript snippet, given an `Anthropic` client and a created `messageBatch`, records each outcome under its identifier:

```typescript
const outcomes = new Map<string, string>();
for await (const result of await client.messages.batches.results(messageBatch.id)) {
  outcomes.set(result.custom_id, result.result.type);
}
```